**Questions and answers about the Windsor.ai for Paid Media plugin**

*Where does the Claude marketplace list Windsor.ai for Paid Media?*
It appears in the Marketing and APIs categories, and Windsor.ai is named as its maker.

*What does its Verified label mean?*
Verified is the plugin's developer tier. A plugin in this tier comes from a developer whose identity Anthropic has verified.

*What does the plugin connect to?*
The plugin includes a connector called Windsor Paid Media, whose address is mcp.windsor.ai.

*Can it build new campaigns, or does it only report?*
It does both. According to the listing, it can create Google Ads campaigns of three types: Search, Display and Performance Max. On Meta Ads it can create campaigns, ad sets, ads and lead forms. For TikTok Ads and ChatGPT Ads, it can create campaigns, ad groups and ads.

*What can it create on Microsoft Ads?*
The listing names three kinds of object for Microsoft Ads: ad groups, keywords and responsive search ads.

*Is there one report that covers every platform?*
Yes. The `/campaign-report` command gives a campaign performance report across every connected ad account. The platforms it names are Google Ads, Meta Ads, TikTok Ads, LinkedIn Ads, Microsoft Ads, Amazon Ads and ChatGPT Ads. An advertiser with connected accounts on LinkedIn Ads and Amazon Ads, for example, would find both within the scope of that command.